To pick a model for a meal-kit company's delivery-route explainer, a developer sends one identical request to five Claude models, changing only the model name. She treats the results as a like-for-like test, although the request never says how hard each model should work.

The unset value is the effort parameter, which steers adaptive thinking (the model deciding how much to think). Its default on the Claude API varies:

| Default effort | Models |
| :---- | :---- |
| `high` | Claude Opus 5, Claude Fable 5.2 |
| `medium` | Claude Opus 5.6, Claude Sonnet 5.6, Claude Haiku 5.5 |

Two of her runs were at `high` and three at `medium`. Setting effort explicitly to one level on all five requests removes that difference. If she adds another model, she should check for a listed default first, because models with no default effort don't support the parameter.